The written-consent skill of Anthropic's corporate-legal plugin (anthropics/claude-for-legal) sets three rules for Claude when matter workspaces are enabled. It is to load the active matter's `matter.md` for matter-specific context and overrides. It is to write outputs to the matter folder:

```
~/.claude/plugins/config/claude-for-legal/corporate-legal/matters/<matter-slug>/
```

And it is never to read another matter's files unless `Cross-matter context` is `on`.